**Who scans servers listed in the MCP Registry**

The MCP Registry, the official centralized metadata repository for publicly accessible Model Context Protocol (MCP) servers, delegates security scanning to two parties. The first is the set of underlying package registries, such as npm, PyPI and Docker Hub, which host the code and binaries that registry entries point to. The second is downstream aggregators, such as MCP server marketplaces, which pull the registry's metadata and can add checks of their own. The registry is currently in preview, so breaking changes or data resets may occur before general availability.